It is mid-afternoon, and three agents are partway through reconciling invoices for a bookkeeping app. The developer has edited `CMA_SANDBOX_WORKSPACE_KEEP` in `.env` to restore the idle cleanup limit, the idle time after which self-hosted Claude Managed Agents deletes a session's `/workspace` files. He wants to make the change take effect right away.

On Docker Compose, the new limit is applied by running this command in the Compose directory of the release that is running:

```bash
docker compose up --build -d
```

The command stops running sandboxes, so the three reconciliations would lose theirs mid-task. He should wait until no session is running and run it then. He should also have copied any session files that he wants to keep, because sessions already past the limit can lose their files within minutes after it applies.